**Q: How do I set up Voyage embeddings in LangChain the way the Claude RAG agent tutorial does, and which model name goes in?**

The model is `voyage-2`. The Claude Cookbook tutorial "Claude RAG agents with LangChain v1", published March 14, 2024, connects to Voyage AI in two lines of Python:

```python
from langchain_community.embeddings import VoyageEmbeddings
embed = VoyageEmbeddings(voyage_api_key=VOYAGE_API_KEY, model="voyage-2")
```

The class is imported from `langchain_community.embeddings`, and the notebook pins `langchain-community==0.0.27` and `voyageai==0.2.1`. Your Voyage AI key, held in the `VOYAGE_API_KEY` variable, is passed through the `voyage_api_key` argument. The resulting `embed` object is what the tutorial uses to turn document text into embeddings, the vectors that later go into its Pinecone index.